**Values such as 0.2 and 0.9 that the compatibility layer refuses**

Take a request with `temperature` at 0.2, or one with `top_p` at 0.9, sent by an OpenAI SDK to `claude-opus-4-7`. Each comes back with a 400 error. The first value is below 1 and the second differs from `0.99`, and the OpenAI SDK compatibility layer rejects both conditions on Claude 4.7 and later models as well as on Claude Mythos Preview. Removing the two fields altogether is the fix.